The TouchDesigner plugin for Claude, which is used to build and refine TouchDesigner projects, includes Tdmcp and six skills. Tdmcp runs on the user's own computer. The skills, whose names all begin with `td-`, are `td-general`, `td-build-planning`, `td-chop-family`, `td-colab`, `td-comp-architecture` and `td-dat-family`. Each skill has a description in the plugin's marketplace listing that says what it covers and when to use or load it.